**Q: I keep seeing two ways to get a Claude Managed Agents session going. How do I choose, and is combining them the safe option?**

Choose one, and never send both as the kickoff. The kickoff is the event that starts the agent working in a new session, and it comes in two forms.

`user.define_outcome` with a rubric is the default when the job is one deliverable, such as a report, a dataset or a pull request. The rubric is a list of explicit criteria that can be graded independently.

`user.message` covers the other kinds of jobs: conversational sessions, agents that answer a stream of questions or requests, and runs that change records in outside systems instead of producing an artifact.

Ask whether the job ends in one checkable thing. If it does, define an outcome.